**Where do I read the HTML mockup for each option? I've turned on HTML previews for AskUserQuestion.**

Read it in your `canUseTool` callback. In the Claude Agent SDK's AskUserQuestion HTML previews demo (TypeScript), previews are enabled in the `query()` options:

```ts
toolConfig: { askUserQuestion: { previewFormat: "html" } }
```

When Claude calls the `AskUserQuestion` tool, `canUseTool` fires and receives the questions. Each option's HTML fragment sits at `questions[].options[].preview`, next to its `label` and `description`.

Handle a missing preview as well. In the demo, Claude includes previews where they help, such as color palettes, and omits them for yes/no questions or plain text picks. Without `previewFormat: "html"`, options carry only `label` and `description`.